# Worked example: a "we filed it" note with the client-letter skill

A law student at a clinic has just filed an answer with the court and wants to tell the client. The client-letter skill, part of the legal-clinic plugin in Anthropic's claude-for-legal repository, has a template for this job called "Brief status update". It covers routine "we filed it" and "we're waiting" notes. A fuller account of where the case stands would go through `/status client` instead.

Above the template sits a review label, addressed to the student and not to the client:

`[AI-ASSISTED DRAFT — requires review per plugin config supervision step]`

The student strips that label before sending. With the skill's sample wording for a court filing chosen, the letter reads:

```markdown
Dear [Client],

Quick update: We filed your answer with the court on [date].

**What's next:** The court will schedule a hearing and let us know the date.

You don't need to do anything right now. We'll let you know when we do.

[Student name]
Law Student, Certified Legal Intern
Under the supervision of [Supervising Attorney]
[Clinic name] | [phone] | [hours]
```

The body has three parts: one line on what happened, one "What's next" line, and a reassurance that the client has nothing to do at the moment. The sign-off identifies the student as Law Student, Certified Legal Intern, names the supervising attorney, and lists the clinic's name, phone and hours.

A plain-language check then applies to the draft. Its standards come from the clinic's configuration file, `~/.claude/plugins/config/claude-for-legal/legal-clinic/CLAUDE.md`: sentences stay short, jargon stays out, and the reading level target is enforced.